**Our SSO is half done. Can I push Claude Cowork out now and finish the rest later?**

Hold off. In an enterprise rollout, Claude Cowork (Claude's agentic mode for multi-step knowledge work, where users delegate tasks and get finished deliverables back) should be deployed only after three things are confirmed working: identity, access controls, and connectors. Identity means your SSO and SCIM setup and the IdP groups that everything else references. Access means the role-based access controls that decide which Claude product surfaces each group can use. Connectors are the links to tools such as Slack, Google Workspace, and M365. Deployment and launch come after all three have been checked, not alongside them, so finish and test the SSO work first.